The product writer for an interior-design moodboard tool is drafting the confirmation screen shown after a client closes an account. The draft reads "everything is gone", and the writer asks engineering whether that matches what Claude Platform does.

It overstates the result. The backend deletes the client's user profile, the per-customer record, through `DELETE /v1/user_profiles/{id}`. That call removes the profile and the details the developer supplied for it, including `name`, `external_user_details`, and `metadata`.

Two things remain afterward. Anthropic keeps its trust and safety records about that user profile ID. The developer's workspaces also stay, along with the data stored in them, such as files and message batch results. If the tool uploaded a client's room descriptions as files, deleting the user profile leaves those files in place, and they need their own deletion.